The audit-automation skill belongs to the Workflow Builder for GoHighLevel plugin in the Claude marketplace. It checks a GoHighLevel workflow for mistakes and gives the fix for each one it finds. The plugin's listing offers these examples of what it looks for: no stop after a reply, double messages, texts sent at night, missing consent, gaps and dead ends.